**Q: Can I give one subagent a smaller auto-compact window? I was thinking 50,000 tokens. TypeScript Agent SDK.**

You can lower it, but not that far. The `autoCompactWindow` field on `AgentDefinition`, the type that configures a subagent, takes a token count of `100000` or more, so 50,000 is below the allowed range. The field lowers the auto-compact window for that agent when it runs as a subagent, and it needs TypeScript Agent SDK v0.3.296 or later.

The smallest value looks like this:

```typescript
const researcher = {
  description: "Use this agent to read through large codebases",
  prompt: "You read code and report findings.",
  autoCompactWindow: 100000
};
```